An application that prints the current time at the top of its system prompt pays to write the entire conversation to the Claude prompt cache on every call, because changing text sits ahead of the stable prefix. Anthropic saw the same result when a status line of just 25 tokens opened the system prompt; relocating that line to the close of the latest user turn preserved the cache read. The clock value, like a queue position or any other per-request text, should therefore go at the end of the newest user turn, past the last cache breakpoint.